An entry in a configuration file does not prove that an integration works. If Claude treated every connector named in `.mcp.json` as live, a litigator could be told that a tool works when it is not responding, and mixing up those two states destroys trust. For that reason, the word "available" is reserved for connectors that are merely listed, and "connected" for those that actually respond. This distinction, with the instruction to check connection rather than configuration, belongs to the `/cold-start-interview` skill of the litigation-legal plugin in anthropics/claude-for-legal.